# Specification: a pre-send check for `clear_at` messages in Python

This function inspects a `messages` list before it goes to `client.beta.messages.create` in the Anthropic Python SDK. It targets turn-scoped system messages, a Claude Messages API beta in which `clear_at: "next_user_message"` limits a system message to the period before the next user message.

```python
BETA = "mid-conversation-system-clear-at-2026-08-21"

def check(messages, betas):
    problems = []
    for i, m in enumerate(messages):
        if "clear_at" not in m:
            continue
        if BETA not in betas:
            problems.append((i, "beta flag missing"))
        if m["role"] != "system":
            problems.append((i, "clear_at on a non-system role"))
        if m["clear_at"] not in ("next_user_message", "never"):
            problems.append((i, "unknown clear_at value"))
        if m["clear_at"] == "next_user_message":
            if "output_config" in m:
                problems.append((i, "output_config present"))
            if not isinstance(m["content"], str):
                if any(b["type"] != "text" for b in m["content"]):
                    problems.append((i, "non-text block"))
    return problems
```

**Beta flag.** Lacking it, the API answers `messages.3.clear_at: Extra inputs are not permitted`. The value belongs in the `anthropic-beta` header (`betas=[BETA]` in Python). InvokeModel on Amazon Bedrock (`bedrock-runtime`) takes it in the body's `anthropic_beta` array instead.

**Role and value.** These two checks mirror "clear_at is only permitted on role 'system' messages" and "Input should be 'next_user_message' or 'never'".

**Content.** A string or `text` blocks are the only accepted content. A `tool_addition` block, a `tool_removal` block or `output_config` draws a 400 error. Move them to their own `role: "system"` message with no `clear_at`.

**Left to a reviewer.** The function does not check caching or placement rules. It also cannot tell who wrote the history. In few-shot examples or imported transcripts, a turn-scoped message already followed by an assistant turn and a user message never renders: unset `clear_at` to show the text on every request, or drop the message. History holding thinking blocks that Claude returned is exempt from that advice and must be resent untouched, `clear_at` included.